Code that parses a Claude Enterprise member's Claude Academy record from the Admin API finds the person in `actor`, the course in `course_id` (such as `acco_tk9do23ky8ac`) and `course_title`, the state in `status`, and the times in `created_at`, `updated_at` and `badge_issued_at`. The record's own identifier is `id`, for example `acen_01HXYZABCDEFGH`, and its `type` is `academy_enrollment`. These items arrive in the `data` array of the enrollments list response, next to a `next_page` field. When no enrollments count toward the organization, `data` is empty.